**Q: I allowed `Monitor` in my Claude Code permissions, and a WebSocket isn't a shell command. So why is the watch still getting blocked?**

Look for a deny or ask rule written `Bash` or `Bash(*)`. A rule on every Bash command also covers Monitor tool calls that open a WebSocket. A deny rule blocks the watch, and an ask rule makes Claude Code prompt you despite your `Monitor` allow rule.

To let these watches run, narrow the rule to the commands you mean, such as `Bash(rm *)`. The ask rule, and a deny rule added during a session, cover these watches in Claude Code v2.1.319 or later.